Dana runs operations at a publishing house and was preparing slides on the company's use of the Anthropic API. She already had a line about general information security, but she wondered whether Anthropic holds anything that deals with AI specifically.

It does. For commercial products such as Claude for Work and the Anthropic API, Anthropic maintains ISO/IEC 42001:2023, the credential that covers AI Management Systems. It is distinct from ISO 27001:2022, which Anthropic also maintains and which covers Information Security Management.

On her slide, Dana should write the identifier in full as "ISO/IEC 42001:2023 (AI Management Systems)" and make clear that it refers to Anthropic's commercial products. Consumer products such as Claude Free, Pro and Max are addressed separately. For further detail or copies of the compliance documentation, she can visit Anthropic's Trust Portal.